A developer at a property management company is building an inbox for text conversations with tenants. It should show a user's threads in descending order, keep a thread in sync and open a thread's details. She expects to need three permissions.

One scope covers those three Zoom Phone endpoints. The Zoom plugin for Claude's `granular-scopes.md`, which matches Zoom API endpoints to granular OAuth scopes (per-endpoint permission strings), lists `phone:read:sms_session` for "List user's SMS sessions in descending order", "Sync SMS by session ID" and "Get SMS session details". For each of them it appears in three forms:

```
phone:read:sms_session
phone:read:sms_session:admin
phone:read:sms_session:master
```

She picks one form for her app, and it matches the ordered list, the sync and the detail view alike.